**`anthropic-version` and `anthropic-beta` on List Service Account Workspace Members**

`anthropic-version` and `anthropic-beta` are the two optional headers accepted by List Service Account Workspace Members, the beta Claude API endpoint at `GET /v1/organizations/workspaces/{workspace_id}/service_accounts`. The first is a string, and the second is an array of AnthropicBeta values. A version header can look like this:

```
anthropic-version: 2026-10-21
```

Separately from these headers, the request needs an `org:admin`-scoped OAuth access token.